A developer implementing nested work items asks a design question: when every small piece under a story is finished, should the story close itself? In the Canopy `BUILD_PLAN.md`, from the archived repository anthropics/riv2025-long-horizon-coding-agent-demo, the answer is no. Canopy is the JIRA-like project management app that the plan specifies, and scenario 6 tests its sub-tasks.

The tester creates the story "Implement checkout flow" and adds three sub-tasks: "Design checkout UI", "Implement payment integration" and "Add order confirmation page". The story's progress count must read 0/3, then 1/3 after the first is checked off, then 3/3 when all are complete. Each sub-task must have its own issue key. The final step states the rule: "Parent story remains in original status".